**What's the data retention story for Agent Skills? And is the feature production status or still experimental?**

Agent Skills has stable status, so it is not a beta or experimental feature. On retention, Agent Skills is not eligible for zero data retention (ZDR). Skill data is retained according to standard policy. Treat status and ZDR eligibility as two separate properties: being stable doesn't make a feature ZDR-eligible, and Agent Skills is a case where the first holds and the second doesn't. When you package instructions, scripts, or templates into a Skill for Claude, expect standard retention to apply to that Skill data.